**I generate the fallback list from config. What should my validator enforce before calling the Claude API?**

For server-side fallback (beta `server-side-fallback-2026-07-01`), check both length and uniqueness. The `fallbacks` list holds three entries at most; a fourth causes a 400 `invalid_request_error`:

```text
fallbacks: List should have at most 3 items after validation, not {count}
```

Each entry must also lead to a different model. When two entries resolve to the same model, the API answers with another 400:

```text
`fallbacks[{index}].model` '{entry}' duplicates an earlier entry in the fallback chain.
```

The duplicate test is about which model the entries resolve to. Fix the first error by trimming to three or fewer entries, and the second by removing one of the pair.